**`hosts`, `methods`, and `updated_fields` under a customer-managed encryption key**

`hosts` and `methods` describe what a rule matches in Claude Tag's rule events, and `updated_fields` names what changed in `ccr_agent_proxy_credential_updated`. Fields such as these are empty in the Activity Feed when your organization uses a customer-managed encryption key. They're also empty when your organization couldn't be checked for such a key. The kind of change makes no difference. Credential and rule events still keep their IDs in both situations. The Claude Tag API is a beta that only Claude Enterprise organizations can use.